# Exercise: predict what this Agent Skills script does

The Python SDK script below sends two Claude API Messages requests that load Anthropic's pre-built Agent Skills. Assume the application uses prompt caching. Predict each answer before reading it.

```python
client = anthropic.Anthropic()

xlsx = {"type": "anthropic", "skill_id": "xlsx", "version": "latest"}
pptx = {"type": "anthropic", "skill_id": "pptx", "version": "latest"}

def run(skills, prompt):
    try:
        return client.messages.create(
            model="claude-opus-5-6",
            max_tokens=4096,
            container={"skills": skills},
            messages=[{"role": "user", "content": prompt}],
            tools=[{"type": "code_execution_20250825", "name": "code_execution"}],
        )
    except anthropic.BadRequestError as e:
        if "skill" in str(e):
            print(f"Skill error: {e}")
        else:
            raise

run([xlsx], "Analyze sales data")
run([xlsx, pptx], "Create a presentation")
```

**Does the second call hit the cache built by the first?** No. Going from `[xlsx]` to `[xlsx, pptx]` alters the prefix, so the call is a cache miss.

**Why does a `container` value affect caching?** The Skills it lists are written into the system prompt in a fixed order. An identical list gives an identical cacheable prefix, which is why the list and its order should stay constant across requests.

**Do both calls run in the same container?** No. Neither call specifies an existing container ID, so each gets a fresh, isolated code execution container.

**Could a Skill's script fetch the sales data from a web service, or install a missing library?** It could do neither. The container has no network access, and only its pre-installed packages are available.

**What happens to a bad request whose message never mentions a Skill?** The `else: raise` branch passes it to the caller. Only an `anthropic.BadRequestError` whose text contains `"skill"` is printed and handled as a Skill problem.